A tag reading `[UPDATED: date]` in an investigation memo shows that a section was changed and that the attorney has not yet reviewed it. Before making such changes, Claude asks whether the whole memo or only the affected sections should be revised, and earlier drafting is kept while the updates go in. These rules apply when a memo already exists, and they come from the internal-investigation skill of the employment-legal plugin in Anthropic's claude-for-legal GitHub repository.